Before employees open Claude Cowork, they should have heard from leadership what the product is, the reasons the organization chose it, and what is coming. That message should stress handing real work to Claude over simply chatting. Employees also need to know when training happens, where the self-service resources are, and which colleague serves as their department's champion, the adopter who supports peers. All of this belongs to the pre-launch stage of the rollout communications, timed two weeks ahead of launch.